Pro, Max, and Ultra subscribers don't have to move recurring work from their computer to the cloud by hand, because the move happens automatically. Team and Enterprise users get the same automatic move under one condition: Cowork in the cloud must be turned on. The items that move are Claude Cowork scheduled tasks that were originally created on the person's computer.